**If I connect Xero to Claude through the plugin, Claude could end up editing my books, right? And I assume it keeps a copy of whatever it pulls.**

The plugin's listing in the Claude marketplace says otherwise on both points. Claude's connection to Xero through the plugin is read-only, which means it can retrieve your financial data but is not given access to change it. On retention, the listing states: "Any data retrieved is used only to respond to your questions and is never stored between sessions." So when you ask about your cash position, for example, the figures Claude fetches are used for answering you, and according to the listing they are not kept from one session to the next.